**`find_learning_components_from_standard` in the ELA sequence**

`find_learning_components_from_standard` is a Learning Commons Knowledge Graph tool that supplies sub-skill descriptions for a standard. In the ELA sequence of `k12-lesson-differentiation` (anthropics/k12-teacher-skills), Claude uses it to obtain up to 5 descriptions, for K-2 standards only:

```
find_learning_components_from_standard(caseIdentifierUUID)
```

For grades 3 and up, learning components are not yet available in the graph, so the skill tells Claude to skip the call and draft sub-skills from the standard statement. The sub-skills serve to verify that all learning components remain in scope across all three tiers.